Gareth compares delegated research results in Claude Code and labels each with the model that was requested. A colleague points out that some labels may not match what actually ran.

The colleague is right. The `Agent` tool spawns a subagent, and the `model` value in its `tool_input` is the request. A `PostToolUse` hook, which runs after the call, can read `resolvedModel` in `tool_response`, for example `"claude-sonnet-4-5"`. Its meaning depends on `status`. On a `completed` response it names the model that the subagent started on, which can differ from the requested one when `availableModels` or another override applies. On an `async_launched` response, sent for background subagents, it names the model in use when the agent moved to the background, so any swap before that moment is reflected. Gareth records `status` and `resolvedModel` together.